An essay feedback service for high schools submits each class's work to Claude in bulk, with the same long grading rubric at the front of every request. By December 2024, the developer had two complaints: trial runs accumulated with no cleanup step, and she wanted the repeated rubric reused more often than it was.

The Message Batches API, which processes large batches of messages asynchronously, received an update for each. On December 19, 2024, it gained a delete endpoint, which her cleanup script could call for batches she no longer wanted. On January 10, 2025, Anthropic optimized prompt caching support in the Message Batches API to improve the cache hit rate, the share of requests that reuse cached prompt content. Caching the rubric in her batch requests is what lets the service benefit from that optimization.